# How the hosted merchant agent stays tied to its shared definitions

The anthropics/commerce-agents repository contains a merchant agent, built on Claude, that a business's staff use to run the back office. The agent is defined once (prompt, skills, tool contracts, gates) and runs on the Messages API, the Claude Agent SDK and Managed Agents. On Managed Agents, which is in beta, Anthropic hosts the agent: the platform runs the loop and holds the session, while the skills, prompt and tool contracts come from the repository. Three different mechanisms connect the hosted version to those shared definitions.

**Reference.** The manifest is the file that describes the hosted agent, found at `merchant-agent/managed-agents/merchant-agent/agent.yaml`. It points at the shared `../../skills/` directory. Because of that reference, an edit to a skill reaches the hosted agent at the next deploy.

**Derivation with a check.** Two pieces of the hosted agent are derived from code elsewhere in the repository. The system prompt file, `system.md`, derives from `merchant_agent.prompt`. The custom tools declared in `agent.yaml`, which are the presentation tools that the business's portal executes, derive from `merchant_agent.tools.registry`. The script `scripts/check.py` compares both with their sources, and it does the same for the tool lists printed in `merchant-agent/managed-agents/README.md`.

**Loading at startup.** Back-office systems stay behind an MCP server that the business hosts. The reference implementation, `merchant-mcp-server`, reads its tool descriptions from `merchant_agent.tools.registry` when it starts.

The registry therefore has two consumers on this path. The manifest's custom tools derive from it and are compared against it by `scripts/check.py`, and the MCP server takes its descriptions from it directly at startup.